Suppose an application built on the Claude API defines its own `get_weather` tool and a user asks about conditions in San Francisco. The lookup has to happen in the application's code, and Claude needs the answer before the exchange can proceed. The application runs the function with the input Claude supplied, returns the output in a `tool_result` message, and carries on with the conversation. The signal that starts this cycle is a `tool_use` block in Claude's response.